Keepers at a public aquarium ask their assistant to record salt levels, but the `Log_Salinity` function is never found. A colleague blames the capital letters and proposes renaming everything in lowercase.

Casing can be ruled out: in the regex variant of the Claude API's tool search tool, `tool_search_tool_regex_20251119`, matching is case-insensitive. Start by reading the four fields that are searched, which are the tool's name, description, argument names and argument descriptions. Next, take the `pattern` from the `input` of the `server_tool_use` block and test it in Python:

```python
import re
print(re.search(r"salt", "Log_Salinity", re.IGNORECASE))
```

This finds no match, because "salt" doesn't occur in the name. Repeat the test against the description and argument text. If the pattern matches none of the four fields, add common keywords such as "salt" to the description.